Before the rest of a law school clinic's setup interview goes ahead, three checks come in sequence: the supervising-attorney role check, ethical preconditions, and integration availability. Together they are called Part 0. Claude is instructed to begin the professor interview with them by the cold-start-interview skill, which ships in the legal-clinic plugin of Anthropic's claude-for-legal GitHub repository.